**`egress.allowed_hostnames` and refused requests**

`egress.allowed_hostnames` is the setting of a self-hosted Claude Managed Agents server that decides which hosts the egress gateway, `cma-egress`, connects to. Any sandbox request to a host missing from it is refused with a `403` error. With only `api.github.com` listed, for example, a command that contacts any other host gets that error. Entries are exact public hostnames, and wildcards aren't allowed.